**`budget` is create-time only and stops new calls, not open ones**

`budget` has to be set when a Claude Managed Agents session is created, since it cannot be added later. Its amount is in cents, so "500" means $5. In a session with async tools, reaching it prevents new calls from running. It does not halt everything: scripts that the agent has open can continue, their open calls can continue, and a waiting call that you allow still runs. As a result, the list cost can pass the cap.